**Q: I've maintained WordPress sites for years. Is the Build with WordPress plugin for Claude only useful when starting from scratch?**

It is not limited to new projects. With the Build with WordPress plugin, listed in the Claude plugin marketplace on claude.com, you can build four kinds of things with Claude: WordPress themes, plugins, custom blocks and online stores. The listing names four situations, and a brand new project is only one of them. The others are scaffolding a block plugin, making changes to a theme and adding commerce to a site. In all of these cases, the listing says, Claude writes clean, well-structured code. That description of code quality is the listing's own claim.